Sending a user to `https://auth.claude.com/oauth/authorize` takes two fixed parameters (`response_type=code` and `code_challenge_method=S256`), three about the app's request (`client_id`, `redirect_uri`, `scope`) and three that are new per sign-in (`state`, `nonce`, `code_challenge`). Anthropic's Python example produces the changing ones as shown below, where `code_verifier` is the Proof Key for Code Exchange (PKCE) value and `create_s256_code_challenge` comes from `authlib.oauth2.rfc7636`:

```python
state = secrets.token_urlsafe(32)
nonce = secrets.token_urlsafe(32)
code_verifier = secrets.token_urlsafe(64)
code_challenge = create_s256_code_challenge(code_verifier)
```

Together the eight parameters form the query string of the authorization URL in the Claude Platform beta Sign in with Claude.